Gating a tool behind human approval on the Go SDK's beta tool runner for the Claude API happens in the tool's handler, which returns a "user declined" result when it should not execute. The loop offers no place to deny the call, because Go's runner lacks the take-over that TypeScript, Java, PHP and Ruby provide. The method that might look like the equivalent, `AppendMessages`, neither takes over the turn nor keeps the function from running.